**Right after I added the isolation headers for Zoom's HD features, images from other domains stopped loading on my page. Why, and how do I get them back?**

The cause is `Cross-Origin-Embedder-Policy: require-corp`, one of the two headers used to enable SharedArrayBuffer for the Zoom Meeting SDK Web. That value blocks third-party resources that lack CORS headers. The Zoom plugin's SharedArrayBuffer guide, in the anthropics/knowledge-work-plugins repository, offers two fixes.

One is to use `credentialless` instead of `require-corp`, which the guide describes as more compatible with third-party content:

```
Cross-Origin-Embedder-Policy: credentialless
```

The other is to add `crossorigin="anonymous"` to the external resources, such as `<img>` tags:

```html
<img src="https://example.com/image.jpg" crossorigin="anonymous">
```